When Anthropic acts against one of its customers, a website-builder platform wants to hide that customer's AI writing button at once and bring it back when the action is lifted. Today someone flips the switch by hand after noticing.

Organization webhooks let Anthropic notify the platform instead. Anthropic added them to the Admin API on October 20, 2026, in beta, with the `webhooks-2026-10-07` beta header. They work with user profiles, which identify the end customer behind each Claude API request.

The `/v1/organizations/webhooks` endpoints register webhook endpoints for two event types. One is for when Anthropic restricts or bans one of the organization's user profiles, and the platform can hide the button on it. The other is for when the restriction or ban ends, which is the cue to restore the button. To request access, the company contacts its Anthropic account team.